Getting a real marketplace source into Claude Code's suggested README install line depends on what you validated. In a run against the marketplace's directory, the `origin` remote of the top-level `.git` directory supplies it, and you type it yourself when that remote is absent or can't be used. In a run against the plugin's directory, switch to the marketplace's directory if the plugin is listed from inside it, or enter the source by hand if it's listed from somewhere like a GitHub repository. These steps resolve the `<owner>/<repo>` placeholder in the `Advice` block of `claude plugin validate` (v2.1.295 or later).